**Choosing how Claude Code Action runs in v1.0**

Deciding how the action runs no longer takes a setting from the workflow author in Claude Code Action v1.0, because the action picks automatically from its context. That is why the migration guide's table of breaking changes gives "Auto-detected" as the replacement for one old input. The input in question is `mode`, which v0.x workflows filled in with lines like the two below, and which v1.0 deprecates.

```yaml
mode: "tag"
```

```yaml
mode: "agent"
```